# How to Answer Zoom's URL Validation Request in Node.js

When you configure a webhook endpoint, Zoom sends it a validation request. These steps follow the webhook verification reference in the partner-built Zoom plugin for Claude, found in the anthropics/knowledge-work-plugins GitHub repository.

**Step 1: Recognize the request.** The body is JSON. Its `event` field names the validation event, and its `payload` object holds a string called `plainToken`:

```json
{
  "event": "endpoint.url_validation",
  "payload": {
    "plainToken": "random_token_string"
  }
}
```

**Step 2: Hash the token.** Calculate an HMAC-SHA256 of `payload.plainToken`, using your webhook secret token as the key, and encode the digest as hex.

**Step 3: Reply with both values.** The JSON response has two fields. The `plainToken` field repeats the token you received, and the `encryptedToken` field holds the hash.

The plugin's Node.js example does all three steps in one route handler:

```javascript
const crypto = require('crypto');

app.post('/webhook', (req, res) => {
  const { event, payload } = req.body;
  
  if (event === 'endpoint.url_validation') {
    const hashForValidation = crypto
      .createHmac('sha256', WEBHOOK_SECRET_TOKEN)
      .update(payload.plainToken)
      .digest('hex');
    
    return res.json({
      plainToken: payload.plainToken,
      encryptedToken: hashForValidation
    });
  }
  
  // Handle other events...
  res.status(200).send();
});
```

The `if` condition separates the validation request from everything else that reaches `/webhook`. Inside the branch, `WEBHOOK_SECRET_TOKEN` is the HMAC key, `.update()` receives the token, and `.digest('hex')` produces the encoded hash. The `return` in front of `res.json(...)` ends the handler once the validation reply is sent. Any other event skips the branch, passes the comment where its handling belongs, and is answered with `res.status(200).send()`.